**Lecture notes: working memory, and what fills it, on the Claude API**

Two bodies of text shape an answer from a Claude model, and they are easy to confuse. One is the large corpus the model was trained on. The other is the context window: all the text the model can reference while it generates a response, including that response itself. The window acts as the model's "working memory", and it is the part a developer controls.

*What occupies it.* Everything in a request counts:

- the system prompt
- the tool definitions
- every message in `messages`, including tool results, images and documents
- the output Claude generates for the turn, extended thinking included

A short user question sent with lengthy tool definitions and several attached documents is therefore a large request.

*How it fills.* A turn in a standard API conversation has two phases. In the input phase, the model receives all previous conversation history plus the current user message. In the output phase, it produces a response, and that response becomes part of the next turn's input. Earlier turns are preserved completely, so turn 3 carries the messages and replies of turns 1 and 2. A conversation that keeps going approaches the limit, and the limit can cut off the output of a turn.

*Why a fuller window can be worse.* A larger window lets a model handle longer and more complex prompts, but accuracy and recall degrade as the token count grows. This effect is called *context rot*. Because of it, curating what is in context is just as important as how much space is available: an old tool result that no longer matters still adds to the token count.